Kenji maintains an internal dashboard for a platform team with dozens of token issuers in its Anthropic organization. Each request brings back only 20 entries, and he would like to fill the table in fewer calls.

Twenty is the default page size of List Federation Issuers, the beta organization endpoint `GET /v1/organizations/federation_issuers` in the Claude API. The optional `limit` query parameter sets the number of results per page. Its minimum is 1 and its maximum is 100, so Kenji can ask for up to 100 at once:

```
GET /v1/organizations/federation_issuers?limit=100
```

An organization with more than 100 issuers still needs further requests, passing the response's `next_page` cursor as the `page` parameter. Every call needs an OAuth access token with the `org:admin` scope; Admin API keys are not accepted.